**Why a triage result may not travel across jurisdictions**

GDPR, state consumer privacy laws and sectoral laws differ materially in their rules, in what triggers an assessment and in their lawful bases. A privacy classification made under one scope may therefore not apply as written when the data subjects, the controller or the activity itself sit under another. Anthropic's claude-for-legal Privacy Counsel plugin attaches this warning to its `use-case-triage` skill, which works from whatever jurisdictional scope the user's configuration sets.